**"Legacy" status of the `enumNames` schema under SEP-1330**

"Legacy" is the label that SEP-1330, a Model Context Protocol (MCP) proposal created on 2025-08-11, gave to the existing enum schema built on the non-standard `enumNames` property. The label meant the schema was still supported for the time being. Marking it deprecated was left for the point when MCP had a proper deprecation strategy. The proposal characterized its `EnumSchema` changes as non-breaking minor improvements. Since SEP-1330 is a historical record, the current MCP specification is what states the authoritative requirements.